**The "Bottom line" block of the vendor review memo**

"Bottom line" is the first heading in the memo template of the `vendor-agreement-review` skill in Anthropic's claude-for-legal repository. It gives two sentences on whether the agreement can be signed and what has to change first, then separate severity counts for legal risk and business friction, then the approver:

```markdown
## Bottom line

[Two sentences. Can we sign this? What has to change first?]

**Issues (legal risk):** [N]🔴 [N]🟠 [N]🟡 [N]🟢
**Issues (business friction):** [N]🔴 [N]🟠 [N]🟡 [N]🟢

**Approval needed from:** [name]
```